Some replies in a ferry operator's passenger chat are meant for the traveler, and others are requests for the app to check a sailing time. The developer needs one branch that tells them apart.

With client-side tool use, a request arrives as a `tool_use` content block. The Python chatbot in Anthropic's customer support agent guide, which calls `claude-opus-5-6` through the Anthropic SDK, tests the type of the last block in the `response` from `messages.create`:

```python
if response.content[-1].type == "tool_use":
    tool_use = response.content[-1]
    func_name = tool_use.name
    func_params = tool_use.input
    tool_use_id = tool_use.id
```

`name` says which tool to run, `input` holds the arguments Claude specified (such as a route and a date), and `id` identifies this call so the result can refer to it later as `tool_use_id`. When the check is false, the chatbot looks for a `text` block and shows that to the passenger.